A cloud architect at a video-captioning company asks whether roles created for Anthropic could use her other encryption keys, or decrypt with the bucket's key directly. She is drafting extra restrictions to be safe.

The setup file for customer-owned storage on Amazon S3 already limits both. Customer-owned storage is part of Enterprise Frontier Safeguards (EFS), in beta on Claude Platform, and keeps Sealed Safety Data in a bucket in your own cloud account. Every AWS KMS permission that the roles hold applies solely to the KMS key that the setup file creates for that bucket. In addition, `kms:GenerateDataKey` and `kms:Decrypt` carry the `kms:ViaService` condition for Amazon S3 in the bucket's region. A role can thus encrypt and decrypt with the key only through Amazon S3, and not by calling AWS KMS itself. She can confirm this in the file before running it.